**Test server configuration for sign-up with Claude**

The test server duplicates a connector and its authorization server, and the connector's listing doesn't use it. For sign-up with Claude from a connector (beta), it pairs with a separate OAuth app in the Claude Console, created with the same client type as the main app and set up the same way. That app registers the test server's redirect URI, and its client ID is the one given to the server. Publishing the app is unnecessary.